**Deciding what to do with a request tuned for consistency**

During a Claude API migration, a request that was tuned with a reduced temperature on a model such as Claude Sonnet 4.6 forces a choice. One path removes the parameter and moves on with the defaults, giving up the added consistency. The other leaves that particular request on `2023-06-01`. A third path does not exist, because API version `2026-10-21` has no setting that stands in for a lowered `temperature`. The same two options apply to non-default `top_p` or `top_k`.